A team lead at a game studio keeps some agent configuration in version control for everyone and some on his own machine only. He wants to know which value in his Python code pulls in which file.

The `setting_sources` option of `ClaudeAgentOptions` in the Claude Agent SDK decides this. The value `"project"` loads `.claude/settings.json`, the version-controlled and team-shared file, along with CLAUDE.md (the agent's persistent instructions) and slash commands (prompt shortcuts). The value `"local"` loads `.claude/settings.local.json`, which is gitignored. The Claude Cookbook's chief of staff agent configures its hooks, scripts that run automatically around tool calls, in that local file. A third value, `"user"`, loads the global `~/.claude/settings.json`.

To get both the shared and the local configuration, he writes:

```python
ClaudeAgentOptions(setting_sources=["project", "local"])
```

Passing `setting_sources=[]` runs the agent in isolation.